**How to set up screen reader mode in Claude Code**

Screen reader mode makes Claude Code print flat text without decorative borders or animations. One environment variable switches it on, and three more tune its timing.

1. **Turn the mode on.** Set `CLAUDE_AX_SCREEN_READER` to `1` (Claude Code v2.1.181 or later). A value of `0` forces the mode off even when the `axScreenReader` setting is `true`. The `--ax-screen-reader` flag takes precedence over the variable.
2. **Protect the startup line.** `CLAUDE_AX_STARTUP_QUIET_MS` holds the first interface render after the startup confirmation line, so the screen reader can finish speaking that line. The default is `3000` milliseconds, `0` renders immediately, and the cap is `600000` (10 minutes). Your first keystroke ends the hold early. This variable needs v2.1.217 or later.
3. **Pace line updates.** `CLAUDE_AX_PREPARK_MS` is the wait before Claude Code writes a new or changed line. It defaults to `0`, meaning no wait, and is capped at `5000`. Before v2.1.287 the default was `50`. It needs v2.1.233 or later.
4. **Pause after plan approval.** `CLAUDE_AX_ANNOUNCEMENT_HOLD_MS` sets how long the screen stops updating once you approve a plan. The default is `1000`, the cap is `10000`, and it needs v2.1.288 or later.

On macOS, Linux or WSL, export the values before launching:

```bash
export CLAUDE_AX_SCREEN_READER="1"
export CLAUDE_AX_STARTUP_QUIET_MS="5000"
export CLAUDE_AX_PREPARK_MS="50"
export CLAUDE_AX_ANNOUNCEMENT_HOLD_MS="2000"
claude
```

These exports last for the terminal session; add them to `~/.bashrc` or `~/.zshrc` to keep them. All four variables are ignored in project and local settings, so placing them there has no effect.